A wealth adviser is preparing for a client who keeps asking whether a certain sector's best years are behind it or ahead. She needs to know how fast it has expanded, how fast it is expected to expand, and what is pushing it either way.

That question matches the "Research growth drivers" part of Step 5 (Industry Analysis) in Task 1 (Company Research) of the initiating-coverage skill. The skill belongs to the equity-research plugin in Anthropic's financial-services GitHub repository. It calls for four items: the historical market growth rate, the projected growth rate over the next 3-5 years, the key trends accelerating or decelerating growth, and the technology changes affecting the industry.

The list looks both backward and forward, and it asks for trends that slow growth as well as those that speed it up.